The director of a small organization that helps volunteer maintainers fix security bugs has far more requests than staff. He is looking for outside support and has heard that Anthropic is offering some.

Anthropic launched the Defender Advantage Fund (0xDAF) on August 21, 2026. It provides $35 million in Claude credits to organizations helping open-source maintainers secure their software, so the support he heard about comes as credits. Anthropic's rationale is that some of the world's most widely used programs run on open-source software, yet these projects are often maintained by volunteers or nonprofit foundations who may lack the resources or personnel to defend them comprehensively.

He should note how the fund began. Anthropic started with a small number of larger pilot grants to learn what works and scales best, and said it would share details on initial recipients in the coming weeks.